AI-generated regulatory citations are sometimes fabricated, misquoted or stale, so a rule should be confirmed before anyone acts on it. The places named for that check are Westlaw, the firm's research platform and the issuing authority's website, and the points to check are accuracy, effective date and current status. Tags such as `[Federal Register]` or `[web search — verify]` show where each citation came from, and the `verify` ones go first. This warning, which covers unchecked policy references too, ends the report template of `policy-diff`, a regulatory-legal plugin skill in Anthropic's claude-for-legal repository.